Which Claude product produced a request, and through what kind of app? A security server that returns verdicts for a Claude Enterprise organization finds the product in `application` and the app kind in `client`, as in `{"application": "claude-ai", "client": "web"}`. The pair describes the request's origin, and Inference hooks delivers it as the `source` object inside the prompt frame sent ahead of inference.